`system` and `system.message` are the two sources of system-level instructions in Claude Managed Agents. `system` is a field on the agent definition; it holds the top-level system prompt and stays fixed for the session's whole lifetime. `system.message` is an event sent mid-session, on supported models, that appends further context as a `role: "system"` turn. Because the event only appends, it offers no way to replace the prompt that `system` set.